To test how a trial's results hold up under different treatments of missing data, a protocol can pre-specify five sensitivity analyses: a conservative worst-case run (intervention = worst, control = best), an optimistic best-case run (intervention = best, control = worst), a complete case run on observed outcomes under the missing-completely-at-random (MCAR) assumption, a tipping point search for the assumptions that would alter the conclusions, and, when missingness may be informative, a pattern-mixture model by missingness pattern. This set is what Anthropic's clinical-trial-protocol skill (anthropics/healthcare repository, file `04-protocol-operations.md`) prescribes for Section 9.4.10, Missing Data Handling.